A museum's collections software needs a rewrite that touches dozens of files, and the one senior engineer is tired of being paged whenever the inexpensive coding agent gets stuck. On Claude Platform, that role can go to an advisor, a second model that the working model (the executor) consults during a task.

Anthropic measured the arrangement on DeepSWE (Datacurve, arXiv:2607.07946, 2026), a benchmark of long-horizon engineering tasks. A Claude Sonnet 5 executor at low effort finished 23 points higher with an advisor than without one.

The conditions matter when planning from that figure. Each pairing ran twice, on August 7, 2026. The consultations went through a client-side advisor loop, not the advisor tool, with identical accounting. Advisor tokens were metered per request, so the engineer's cost estimate should include the advisor's tokens alongside the executor's.